**Archestra.AI, agentgateway, ToolHive and Kody**

Archestra.AI, agentgateway, ToolHive and Kody are the four entries in the "Platforms and gateways" table of the MCP Extension Support Matrix. MCP stands for Model Context Protocol, and the matrix is a community-maintained record of which clients implement which official MCP extensions. All four are grouped there as platforms that manage or route connections between MCP clients and servers. Their links are archestra.ai, agentgateway.dev, github.com/stacklok/toolhive and kody.codes, in that order.